**We just wrapped up an engagement, and it's still my active matter in the AI Governance plugin. If I close it, what happens to the folder and to my active setting?**

With `/ai-governance-legal:matter-workspace close <slug>`, the matter-workspace skill in Anthropic's claude-for-legal repository has Claude work through four steps. It first confirms that `matters/<slug>/` exists. It then appends a "Closed" entry carrying today's date to `matters/<slug>/history.md`. Next, the whole folder moves to `matters/_archived/<slug>/`. Finally, because the matter you closed was the active one, the `Active matter:` line in the practice-level CLAUDE.md is set to `none — practice-level context only`. That reset applies only when the closed matter was the active matter.